Some networks send outgoing traffic through an intermediary instead of letting hosts connect out directly. A team with that layout can still link its private Model Context Protocol (MCP) servers to claude.ai on Claude Enterprise. The containers that form the MCP tunnel stack must get out to Anthropic, and they are able to do so by way of an HTTP forward proxy.